**Why `"enabled"` doesn't fix effort errors that say "enable thinking"**

`thinking: {"type": "enabled"}` looks like the answer when a Claude API 400 error about `output_config.effort` ends in `or enable thinking`, but models that limit effort while thinking is off reject that type. To use `xhigh` or `max`, or to change effort between turns, omit the `thinking` field or send:

```json
{
  "thinking": {"type": "adaptive"}
}
```

The alternative is to leave thinking off and hold a single effort level of `high` or below.